A graduate student named Wen is on a train, steering a data-cleaning task from her phone. She wants to switch the model, and she remembers that in her terminal a list pops up to choose from. No such list is waiting for her here.

Her task runs as a Claude Code cloud session, meaning a session hosted on cloud infrastructure that she can reach from any device. In cloud sessions, four commands skip the terminal picker or slider and take their value directly as an argument: `/model`, `/effort`, `/color`, and `/rename`. To change the model, she types the command and the value on one line:

```text
/model sonnet
```

The other three commands follow the same pattern of command followed by value. Whether a given argument form can be used depends on the availability notes for that particular command.